**Q: Our network has a forward proxy. For most apps I set `HTTP_PROXY`, `HTTPS_PROXY`, and `NO_PROXY`. Same for a Claude Enterprise MCP tunnel?**

Only one of the three applies. Set `HTTPS_PROXY` to the forward proxy's address for two parts of the tunnel stack, the setup component and the tunnel client. Despite the variable's name, the address begins with `http://`, as in `http://proxy.example.corp:3128`.

Leave `HTTP_PROXY` unset. `NO_PROXY` is unnecessary as well, since connections to Anthropic are the only traffic that goes through the forward proxy, so you have no MCP server hosts to exempt. On a network with no forward proxy, skip this configuration entirely.